{CAP} is the slot in the `/math-proof:siege` skill, from Claude Code's math-proof plugin, that holds a round's limit on the number of queries. It equals the WAVE setting (default 4) while the round number is below ESC_ROUND (default 4), and the WAVE_DEEP setting (default 10) from round ESC_ROUND on. The plan brief given to the judge and the ledger.py check command must receive the same number. Passing WAVE to the check in round ESC_ROUND or later would silently set part of the wave aside.